# How to offer fast mode in Code sessions in Claude Desktop on 3P

Fast mode makes some Claude models respond significantly faster at the same quality, for a higher price per token. Claude Desktop on third-party (3P) 20.10192.0 or later lets users turn it on in Code sessions, but only for models that the administrator has marked.

**1. Confirm that the provider offers fast mode for the model.** The setting works on the Claude API, on Google Cloud's Agent Platform, and through an LLM gateway.

**2. Meet the provider's extra condition.**

- On Google Cloud's Agent Platform, the setting works for Claude Fable 5.2, and `inferenceVertexRegion` must be `global`, `us`, or `eu`.
- On the Claude API with an API key, fast mode must also be allowed by the Claude Console organization that owns the key.

**3. Mark the model.** In `inferenceModels`, the list of models that the picker offers, write the entry as an object and set `supportsFastMode` to `true`. This JSON offers fast mode for Claude Opus 5 and leaves Claude Sonnet 5 unmarked:

```json
{
  "inferenceModels": [
    { "name": "claude-opus-5", "supportsFastMode": true },
    "claude-sonnet-5"
  ]
}
```

**4. Know how a refusal looks.** The result depends on who refuses:

| Refusal | Result for the user |
|---|---|
| The Claude Console organization doesn't allow fast mode | The session carries on at standard speed |
| Google Cloud refuses a fast request | The session carries on at standard speed |
| The Claude API or the gateway refuses fast mode for the model | The message can fail until the user turns fast mode off |

The last row is the reason for step 1: marking a model that the Claude API or a gateway won't serve in fast mode can leave users with failed messages.